**Q: Where does srt pick up its config, and can I point it at a different file?**

By default, Anthropic Sandbox Runtime (srt) looks for its configuration at `~/.srt-settings.json`, in the home directory. That JSON file holds the network and filesystem restrictions that apply to the process being sandboxed. To use a file somewhere else, pass its path with the `--settings` flag, placed before the command to run:

```bash
srt --settings /path/to/srt-settings.json <command>
```

Running `srt` without that flag leaves the default location in use.